A retail company's board has asked its head of talent, Arjun, whether the company pays product managers near the middle of the market or toward the top. A single average would not answer that, so he needs a spread of figures. The `/comp-analysis` skill in Anthropic's HR plugin tells Claude to provide percentile bands at four points: the 25th, 50th, 75th and 90th percentiles.

Each percentile is given for three measures: base, equity and total compensation. The skill also tells Claude to include location adjustments and company-stage context, where stage means startup, growth or public. Arjun can run `/comp-analysis` for the product manager role, name the city, and set his company's pay beside the four percentile rows to show the board where it falls.